When a session from a user's machine cannot be found through the Compliance API, some causes are worth checking early. The user may not have been signed in with a Claude Enterprise account, or the Compliance API may not have been enabled for the organization; local session capture is tied to both. A session that is excluded from the list and draws a 404 from the retrieve and messages endpoints fits the behavior defined for local sessions under zero data retention (ZDR).